A logistics startup imports dispatch conversations that a partner company's account created, and its router sends each continued conversation to one of several Claude models. The partner's account has since lost its good standing. The engineer wants to know which routes might lose the reasoning stored in those histories.

The Claude API can drop a thinking block (Claude's returned reasoning from an earlier turn) when another account produced it and that account is no longer in good standing. The rule covers requests to these models:

- Claude Fable and Claude Mythos models
- Claude Opus 5.6, Claude Opus 5.5, and Claude Opus 5
- Claude Sonnet 5.6 and Claude Sonnet 5.5
- Claude Haiku 5.5

The engineer should compare each route's target model with that list. On a matching route, a drop leaves the request working, and the model replies without the dropped block's reasoning.